Not even "hello" gets an answer from the new donor-outreach agent at a food bank. The developer has rewritten its instructions twice, and every message still ends in an error, whatever its length.

When every turn fails on a self-hosted Claude Managed Agents server, the place to start is the model gateway, the service that the server's model calls go through. Check two things first: the gateway's address and its credential.

If both are correct, read the gateway's own log. A log that shows the gateway refusing part of the request means that the gateway has to be changed to meet the model gateway requirements for self-hosted Claude Managed Agents.

One refusal has a workaround on the server. A gateway that refuses streamed calls fails every turn while streaming is on, and streaming can be turned off if the gateway can't be made to accept those calls.